**Late result (async tools, Claude Messages API)**

A late result is a further `tool_result` block for a tool call that was first answered with `status: "running"`. To send one, add the block to your next `user` message and give it the `tool_use_id` of the earlier call. A final late result doesn't need a `status` field, so this one omits it:

```json
{
  "type": "tool_result",
  "tool_use_id": "toolu_01",
  "content": "Job 12 has finished. FAILED test_login"
}
```